**Go SDK v2 mystery: Claude calls succeed in a clean container but all fail on my machine, where a key is exported. Our client factory starts from `anthropic.DefaultClientOptions()` and appends `option.WithAPIKey`.**

The factory is the likely cause. `anthropic.NewClient` already applies `anthropic.DefaultClientOptions()`, so you shouldn't pass its result as well. When you do, the credential it finds in the environment counts as one you passed. On your machine that makes two credentials, the exported key and your `option.WithAPIKey`, and two is an error in v2. Because `NewClient` returns no error, every request fails instead. Drop the defaults from the factory:

```go
client := anthropic.NewClient(option.WithAPIKey(apiKey))
```